**Q: Claude Academy enrollments through the Admin API: open to every Claude Enterprise customer, or are there catches?**

There is one exception within Claude Enterprise. The Claude Academy enrollment endpoints are available to Claude Enterprise (claude.ai) organizations, except those that have HIPAA readiness enabled. An organization with that setting turned on cannot use them.

Claude Console (Claude Platform) organizations have no access to these endpoints at all. Although both organization types call the same Admin API under `https://api.anthropic.com/v1/organizations/`, each reaches a different subset of it with a different Admin API key. Before building on enrollments, confirm two things: that the organization is a Claude Enterprise one, and that HIPAA readiness is not enabled for it.